`worktree.baseRef` in Claude Code's settings doesn't accept a branch name. The setting controls where new git worktrees (separate working directories) branch from, and its only values are `"fresh"`, for the repository's default branch on the remote, and `"head"`, for your current local `HEAD`. When a worktree has to start from one particular existing branch, the setting is the wrong tool, and you create that worktree with git directly.